**Q: Is an MCP tunnel tied to a single deployment? We're on Claude Enterprise, and I assumed a second data center would mean creating a second tunnel.**

A second tunnel isn't required. In Claude Enterprise, one MCP tunnel can run on several clusters or hosts at once. Each cluster or host gets its own install of the tunnel stack, the set of components you deploy with the Helm chart or with Docker Compose, and all of those installs serve the same tunnel. Two conditions come with this layout: every install needs the same routes, and the installs together may run at most three tunnel clients, one for each pod or host.